More teams should join only when a pilot hits its speed target while keeping reverts flat, measured against the baseline. After 30 days live, the other outcomes each have a response. Fast shipping with a higher revert rate calls for tests covering the missed bugs. Slower shipping with no rise in reverts means looking at the bottleneck again. Slower shipping combined with more reverts sends the agent back to shadow mode, where it assesses changes without acting. Anthropic sets out this two-by-two grid in "The path to an AI-native SDLC".